**Our tenant allows user consent. How do I limit Claude's Microsoft 365 connector to one department and keep approvals with admins?**

Require assignment on both Claude applications in Microsoft Entra. When a tenant allows user consent, setting Assignment required on both applications of the Microsoft 365 connector means only an administrator can approve their permissions. Only the people you assign can then use the connector.

Group-based access is supported in two ways. You can set Assignment required on both Claude applications, or you can scope a Microsoft Conditional Access policy to specific security groups, such as the group for that department.